Image, video, carousel and text ads for Reddit, along with campaigns and ad groups, can be built from Claude, according to Markifact. Markifact says that no change goes through until the user has approved it. The building is done by Markifact's Reddit Ads MCP, which the company describes in its Claude marketplace listing for the plugin Reddit Ads by Markifact.